Every test run fails for a team building a freight-booking agent on self-hosted Claude Managed Agents. Their carrier MCP server refuses to list its tools unless the caller presents the team's stored carrier login, and the team keeps rechecking the token-signing setup in search of a mistake.

The failure comes from how the test command works. `cma-server check-gateway` sends an MCP gateway valid and invalid agent tokens, the short-lived JWTs that the server signs to name an agent. It never sends a vault credential, which is a secret that Managed Agents stores in a vault. A receiver that requires that credential to list tools will therefore always fail the command.

The team should test this receiver in a session instead. With `agent_token_header` on the agent's MCP server entry, the vault credential goes in `Authorization` and the token goes in `Agent-Identity-Token`, so the receiver gets both.